**Where a Slack workspace's guest policy comes from in Terraform**

The Anthropic Terraform provider, which is in public beta, includes a data source named `anthropic_beta_claude_tag_slack_workspaces`. It returns Claude Tag's Slack workspaces as a list called `items`. Every item has a `settings` object with the values and a `sources` object that says, for each setting, which settings level the value comes from.

One of those settings is `guest_policy`, which determines what Claude does in a channel while a Slack guest is in it. The nearest settings level that sets the policy decides it, and `items.sources.guest_policy` names that level. The object has six read-only nested attributes:

- `default`
- `slack_channel`
- `slack_default`
- `slack_grid_channel`
- `slack_parent_channel`
- `slack_workspace`

These six fall into two groups. For `default` and `slack_default`, the schema lists no nested fields, so there is no identifier to read from them. The other four levels (channel, Grid channel, parent channel and workspace) each carry an identifier. The split is the same under `items.sources.instructions`.

Two of the identified levels consist of a single read-only string. `slack_channel` has `slack_channel_id`, the channel's identifier, which starts with `slch_`; it has that shape under both `guest_policy` and `instructions`. `slack_workspace` has `slack_workspace_id`, the workspace's identifier, which starts with `slws_`, and this shape holds under `guest_policy`, `instructions` and `environment_id`. That second value is easy to misread: it is not Slack's own workspace identifier, which begins with `T`. A string such as `T0123ABCD` belongs in fields like `items.slack.workspace_id`, whereas `items.sources.guest_policy.slack_workspace.slack_workspace_id` holds an `slws_` value.